Guidance analysis, Step 8 of the earnings-analysis skill in Anthropic's earnings-reviewer plugin, gives Claude two paths. When a company provided guidance, Claude compares it with prior guidance and with internal and Street estimates, assesses its credibility, and identifies the key assumptions behind it. The credibility check asks whether the company has a track record of sandbagging or of beating. When a company did not provide guidance, the skill says to note this explicitly and to supply an independent outlook based on results and commentary.